A frontend developer opens an app that an autonomous coding agent built overnight. The backend code exists, yet the interface never talks to it, and she wonders whether anyone else has documented this failure.

Anthropic's archived riv2025-long-horizon-coding-agent-demo repository, built for the AWS re:Invent 2025 demo, records it in its CLAUDE.md. In the runs for GitHub issues #17 and #22, the agent wrote its CDK infrastructure code and its backend Lambda handlers simultaneously. It never waited for the CI/CD deployment, and it never wired `VITE_API_URL`, the variable that gives the frontend its API address, into the frontend. The project answered with commit `3744400`, which rewrote the prompts so that infrastructure is deployed first. The configuration recorded on 2026-02-26 lists the model as `us.anthropic.claude-opus-4-6-v1`.